Grants that reappear and resources that get destroyed unexpectedly are the two Terraform hazards in retiring an Enterprise Frontier Safeguards (EFS, in beta) bucket on Google Cloud. The first happens when a pipeline is left running, since `terraform apply` gives Anthropic its grants again. The second happens when the state outlives the file: Terraform then plans to destroy everything the state still holds, and `prevent_destroy` offers no protection. Both are avoided by how you handle the setup file, which should stay with its state and be applied by no pipeline.